**A colleague told me Mend AppSec MCP has just one tool for custom SAST protocols, an upload. True?**

Upload is one of five. The Claude marketplace listing for Mend AppSec MCP, which brings Mend.io application security intelligence into Claude, shows these custom SAST protocol tools:

- `mend-custom-sast-protocol-guide`
- `mend-custom-sast-protocol-validate`
- `mend-custom-sast-protocol-upload`
- `mend-custom-sast-protocol-download`
- `mend-custom-sast-protocol-approve`

All five begin with `mend-custom-sast-protocol-`, followed by guide, validate, upload, download or approve. They sit in the same tool list as the others Mend AppSec MCP provides, such as `mend-findings`, `mend-cli` and `mend-suppress`.